A Claude Code project (public beta on Pro, Max, Ultra, Team, and Enterprise plans) coordinates a stream of related tasks, so it is the wrong tool for a lone task. For one task that fits in a session, such as "Fix the flaky login test," start a cloud session yourself. For one task that repeats on a schedule with no conversation around it, such as "Post a dependency report every Monday," create a cloud scheduled task on its own.